**Q: `ant` CLI: need a different Claude API key for one command only. Do I have to re-export the env var and then set it back?**

No. Add the `--api-key-stdin` flag and pipe the key into the command. The piped key overrides the usual one for that single run, and your `ANTHROPIC_API_KEY` environment variable stays as it was.

For example, with the other key held in a shell variable of your own called `OTHER_KEY`:

```bash
echo "$OTHER_KEY" | ant models list --api-key-stdin
```

The next `ant` command that you run without the flag selects its credential in the normal way.